Anthropic's cash-flow-snapshot skill, part of the Small Business plugin, tells Claude to fuzzy-match CSV column headers instead of requiring exact names. It gives these mappings:

```
date → transaction date → txn date
amount → debit/credit
type → category → account type
```

After matching, Claude is to show the header row to the user and confirm the mapping before computing. The skill's stated reasoning is that "one question beats a silent wrong forecast."